**Short version: what habits does Anthropic's customer-support plugin recommend for escalating tickets?**

The plugin's customer-escalation skill, which packages support issues into briefs for engineering, product or leadership, ends with seven best practices:

1. Always quantify the impact.
2. Include reproduction steps when the issue is a bug.
3. Be clear about what you need from the receiving team.
4. Set a deadline and communicate it.
5. Keep ownership of the customer relationship after escalating the technical issue.
6. Follow up proactively.
7. Document everything.

The skill attaches reasons to several of them. Vague escalations get deprioritized, for example, and urgency without a deadline is ambiguous.